For making presentations and slides there are `create_presentation` and `create_slide`; for links there are `create_public_link` and `create_password_protected_link`. An upload URL tool, `create_upload_url`, and an export tool, `export_presentation`, complete the group of six. All of them are creation and export tools of Beautiful.ai MCP, the Beautiful.ai connector listed in the Claude marketplace.